**I thought Claude only gave you text to copy and paste. Can it make an actual spreadsheet or slide deck?**

It can produce real files. In the new Claude experience, which combines chat and Claude Cowork, Claude creates documents, spreadsheets whose formulas work, and presentations that open in PowerPoint. Download them for use anywhere, or stay in the conversation and ask Claude to keep refining them. A request such as "Turn this analysis into a 10-slide deck I can present on Monday" is enough to start. Claude can also build charts, diagrams and interactive visuals directly in the conversation. The merged experience is available on Pro, Max and Ultra plans, and on Team and Enterprise plans where Chat and Cowork unified is turned on.